**Review: A Cleanup Plan for Machines That Ran the Claude Science App**

A researcher drafted this plan after the standalone Claude Science desktop app closed and Claude Science moved into Claude:

```
1. Windows laptop: uninstall the app with --purge
2. Old workstation: erase it, since projects are in my Claude account
3. Lab server: copy the orgs folder, app still running
4. Add all the work from my phone
5. Expect every remote job result to show up in Claude
```

**Step 1: remove the flag.** On Windows, uninstalling with `--purge` permanently deletes the work. A plain uninstall keeps it in the app's data folder, where it can still be added to Claude.

**Step 2: blocked.** The app saved projects, chats, and files on the computer or server where it ran, not in the Claude account. They aren't deleted, but they don't move automatically and can't be opened in the app after access ends. The workstation's `.claude-science` folder, or whichever data location was chosen, may be the only copy, so neither it nor the machine should be erased.

**Step 3: reorder.** Stop the app on the server first:

```
claude-science stop
```

Then, if the institution's data policies allow it, copy the **orgs** folder from the app's data folder to a computer and choose that copy at claude.ai/move-claude-science.

**Step 4: not possible.** App work can't be added from a phone. Repeat the move steps on the laptop and on the workstation separately.

**Step 5: adjust the expectation.** Files that Claude made but didn't save as artifacts or into the user's folders, such as some remote job results, are cleared by the app and don't come over. Results that stayed on the cluster or server can still be copied.